**How long tokens stay on the server with the remote Microsoft 365 connector**

No token is kept server-side after a request ends when Claude Desktop on 3P reaches Microsoft 365 through Anthropic's hosted service. This applies to both tokens in play. The first is the delegated access token, which the desktop app supplies with every request. The second is a short-lived token for Microsoft Graph, which the service obtains by trading in the first through an on-behalf-of exchange for the user. The component that runs this per-request exchange is Anthropic's remote Microsoft 365 connector service.